**Keeping multi-turn and resumed conversations working without V2**

An application that held conversations over several turns, or picked up saved ones, through the V2 session API needs a replacement on TypeScript Agent SDK 0.3.142, because that release dropped V2. For several turns, supply the messages as an `AsyncIterable<SDKUserMessage>`. For a saved session, use `options.resume`. Both are handed to `query()`, the function that the migration targets, with its session options.